A product manager at a customer-newsletter tool is planning an upgrade from Claude Fable 5.1. Another team in her company drafts with Claude Opus 5.5 and likes how clearly it writes, so she asks where Claude Fable 5.2 stands on prose.

Early testers compared it with both. They ranked Claude Fable 5.2's writing higher than Claude Fable 5.1's, and judged its clarity similar to Claude Opus 5.5's.

Two prompt matters still affect what she gets. Claude Fable 5.2 follows style rules closely, so a leftover hard limit on sentence length can make its text choppy and should go if it's no longer needed. And when Claude Fable 5.2 writes a final report after long agentic work, readers usually haven't seen the underlying tool calls or files. For those reports, the system prompt should ask for self-contained writing aimed at an intelligent, low-context reader.